A former investment banker has joined a company's internal acquisitions team. He reads a generated target profile, finds it cooler than the documents he used to write, and wonders whether to add some enthusiasm. The Corp Dev (Corporate Development) template of the S&P Global plugin's tear-sheet skill sets that tone on purpose: analytical and evaluative, not promotional.

Its reasoning is short: "This isn't a pitch — it's an assessment." The skill's IB/M&A profile tells a strategic story for a pitch, whereas the Corp Dev version serves an internal team assessing a potential acquisition. Those readers already know their own company and are asking, "should we buy this, and what would integration look like?" The wording is therefore meant to weigh the target, including its risks and open questions, without selling it.